CLAUDE.md files, which capture a repository's conventions and project context for Claude Code, should be treated like documentation, according to Anthropic's article "How to scale agentic coding across your engineering organization." Teams are advised to update them when architectural decisions change or when new patterns emerge. The article also says those updates belong in pull requests alongside the code changes.